**Separating fast and standard inference usage**

Token usage in fast inference mode and in standard inference mode can be viewed apart with Get Token Usage By Dimension, a beta Claude API endpoint at `GET /v1/organizations/analytics/usage`. For a side-by-side view with values for each mode, group the report with `group_by[]=speed`. To keep only one mode in the report, pass `fast` or `standard` in the `speeds[]` filter.

```
GET /v1/organizations/analytics/usage?starting_at=2026-04-01T00:00:00Z&speeds[]=fast&speeds[]=standard&group_by[]=speed
```